Some hosts supply their own `<html>` and `<body>` tags around the content they display. For those, the html-plan plugin from anthropics/claude-plugins-community can produce a version of the plan page that leaves out both tags, saved as `plan.artifact.html` in addition to the usual `plan.packed.html`. Running the packer as shown below creates it, and the option responsible is the `--artifact` flag of `pack.mjs`:

```
node runtime/pack.mjs plan.html --artifact
```